**Controlling thinking blocks that fail the conversation check**

Requests to the Claude beta Messages API can send thinking blocks back in `messages`, and such a block fails the conversation check if it belongs to another conversation or if the earlier messages were altered afterward. The settings for handling that failure are called block-binding controls. No field among them is required, so passing `{}` means that each control takes its default value. The object carrying these controls is `BetaThinkingBlockBinding`.